**Five misconceptions about Agent Skills, corrected**

Agent Skills are directories of instructions, scripts and reference material that Claude draws on when a request calls for them. Several plausible assumptions about them are wrong.

**"An idle Skill is completely free."** It has a small standing cost. The `name` and `description` from its YAML frontmatter, called Level 1 metadata, are always loaded at startup and use around 100 tokens for each Skill.

**"Equipping a Skill puts all of it in the prompt."** Skills follow progressive disclosure, which means loading in stages. Metadata is always there, the `SKILL.md` instructions come in when the Skill is triggered, and bundled resources come in as needed, so the context window carries only what is relevant at the time.

**"The Skill's files are stored in the agent configuration."** The configuration holds the core system prompt, the equipped Skills and the equipped MCP servers, which connect to remote MCP servers elsewhere on the internet. The contents of Skill directories live in the file system of the agent's virtual machine, alongside Bash, Python and Node.js.

**"Triggering a Skill loads every reference file."** Claude reads just the files a task needs. With dozens available and a task that requires only the sales schema, that one file is loaded and the remainder cost zero tokens.

**"Running a script puts its source in context."** When Claude executes a bundled script like `validate_form.py`, the code stays out of the context window. Output such as "Validation passed" or an error message is all that consumes tokens, which is far more efficient than Claude generating the same logic during the task.